**Anthropic Java SDK 2.35.0 and 2.44.0**

Version 2.35.0 of the Anthropic Java SDK (2026-05-28) added support for the model claude-opus-4-8, for mid-conversation system blocks, and for the field `usage.output_tokens_details`. Version 2.44.0 (2026-06-24) was a later client change that added support for `system.message` streaming events to the SDK.